To have a file-writing tool receive fine-grained streaming with the Python SDK for the Claude API, add one key beside the schema, not inside it. The example passes the definition through `tools=[...]` on a streaming call, and the key doing the work is `"eager_input_streaming": True`. Input then skips server-side buffering and JSON validation, so parse it defensively.

```python
client = anthropic.Anthropic()

with client.messages.stream(
    max_tokens=65536,
    model="claude-opus-5-6",
    tools=[
        {
            "name": "make_file",
            "description": "Write text to a file",
            "eager_input_streaming": True,
            "input_schema": {
                "type": "object",
                "properties": {
                    "filename": {"type": "string"},
                    "lines_of_text": {"type": "array"},
                },
                "required": ["filename", "lines_of_text"],
            },
        }
    ],
    messages=[{"role": "user", "content": "Write a long poem to poem.txt."}],
) as stream:
    final_message = stream.get_final_message()
```